**A conversation about failed browser actions**

*Two developers discuss an executor, the application code that runs Claude's browser calls, for the Claude API's browser use tool (`browser_toolset_20260801`) on `claude-opus-5-5`.*

**Newcomer:** A page won't load. Do I raise an exception and stop the loop?

**Maintainer:** Tell the model instead. A failure during execution goes back as a `tool_result` with `is_error: true`, which `claude-opus-5-5` reads so it can adapt. That is a separate matter from `invalid_request_error`, which the API returns to your code for a malformed request, before the model runs at all.

**Newcomer:** What belongs in that result?

**Maintainer:** The error flag, text describing the failure, and `"toolset_name": "browser"`. This one is for a URL scheme that we block:

```json
{
  "type": "tool_result",
  "tool_use_id": "toolu_01LeUTyqkhRxBFq1QTG3pkwN",
  "toolset_name": "browser",
  "is_error": true,
  "content": "Error: Navigation refused. Only http and https URLs are allowed."
}
```

**Newcomer:** The `content` there isn't an array.

**Maintainer:** A plain string is fine for an error result like this.

**Newcomer:** I could attach a `browser_state` block, the one that lists open tabs, so the model knows where it stands.

**Maintainer:** Don't. The API rejects `browser_state` on any `is_error: true` result, so you would turn a recoverable failure into a rejected request.

**Newcomer:** Is `Error: navigation failed` enough text?

**Maintainer:** It gives the model nothing to act on. Compare `Error: Navigation to https://example.com/status timed out after 30 seconds. The page may be unavailable.` That names the address and the cause. Where you know the next step, state it too, as in `Error: ref_3 is stale or not found on the current page. Re-read the page to get fresh references.`